Two managers at a subscription software company bring different revenue totals to the same meeting. Each figure came from a database query written for the occasion, and neither manager can say how the number was worked out. The finance director wants figures that match and can be traced.

According to the Motley AI listing in the Claude marketplace, the plugin is designed for consistency of this kind. Motley holds shared definitions of metrics, dimensions and table relationships, and Claude answers questions with those definitions instead of writing one-off SQL. The listing gives two results: numbers stay consistent, and users can see how each one was calculated.

With revenue defined in Motley, both managers' questions would draw on that same definition, and the director could look at the calculation behind the total.